**The `!configure` command in Claude Tag**

`@Claude !configure` is a message you send in a Slack channel where Claude Tag works. Claude answers with a link to that channel's Configure page, where you tailor how Claude behaves in the channel.

```text
@Claude !configure
```

The destination is identical to the one opened by the **Configure** link in the footer of Claude's channel replies, so the two routes are interchangeable.